Speed, as a criterion for choosing a Claude model, asks how quickly the model has to respond in the application. It is weighed together with two other criteria: the capabilities the application requires, and the budget for both development and production usage. Fast mode is tied to the speed criterion. It delivers up to 2.5x higher output speed, comes at premium pricing, and works on supported models only.